A developer at a bike-repair chain wants Claude to work on the booking system's code and is unsure what to call first from Java. Claude Managed Agents, reached through `client.beta()` in the Java SDK, needs two steps. First create an agent, a reusable and versioned definition of model, system prompt and tools. Then start a session, a run that references that agent.

```java
var agent = client.beta().agents().create(AgentCreateParams.builder()
    .name("Coding Assistant")
    .model(BetaManagedAgentsModel.of("claude-opus-5-6"))
    .system("You are a helpful coding assistant.")
    .build());

var session = client.beta().sessions().create(SessionCreateParams.builder()
    .agent(agent.id())
    .environmentId(environment.id())
    .build());
```

The order matters because a session needs an agent that already exists. Here `environment` comes from an earlier `client.beta().environments().create` call. Store the agent ID and reuse it for later sessions, keeping `agents().create` out of the request path.